**Q: I've read through a handful of Claude's replies by hand, and my prompt seems fine. My app will see far more messages than that, though. What's the next step up from spot checks?**

Use an eval. An eval is a test that measures Claude's replies against goals you set, and it lets you test a prompt on many more messages than a few manual checks cover.

Checking a few replies is a good start when you build on Claude Platform, for instance right after you add examples to a prompt to get a certain format and tone. An eval is the step after that. The Introduction to evals course on Claude Academy shows you how to do it.